**Telling Claude how a wait ended**

A wait in a Claude async tool loop on the Messages API can end in three states, and Anthropic's Python example has a sentence for each. With finished background results ready to send, it says "A result arrived." With none ready but work still in progress, it says "No news. The wait ended after {held_seconds} seconds.", filling in the time held. Otherwise it says "No call is running." The choice is made once all newly requested calls have been started. The sentence goes into a `tool_result` for the `wait` call through the variable `wait_answer`:

```python
{"type": "tool_result", "tool_use_id": call.id, "content": wait_answer}
```